**The cell-based CLAUDE function: API parameters**

The CLAUDE function, which is used in cells, takes a prompt and a model and then accepts API parameters as additional arguments placed after those two. It also allows an API key to be passed for one specific cell by using "api_key". Both ways of specifying API parameters are given in the evaluation output of the Claude Cookbook's Retrieval Augmented Generation guide, published July 2, 2024.